A marketing automation product connects to dozens of ad, email and analytics services, each contributing its own actions. To avoid sending them all, the developer wrote a keyword matcher that guesses which actions a request needs. It misses whenever a user phrases things unexpectedly.

Tool search, a server-side tool of the Claude API, is meant for this shape of problem: an application has many tools, and only a few are relevant to any given request. Claude discovers the tools it needs from the library dynamically, so not every definition has to be loaded into the context window. A request to pause one campaign no longer depends on a hand-written guess, and it doesn't carry the newsletter and reporting definitions either.

Tool search serves discovery, where Claude finds tools on its own. When the application itself decides that the tool set has changed, mid-conversation tool changes (beta) are the feature for that.